# Questions and answers: retry limits in Claude Code

**How many times does Claude Code retry?**
Up to 10 times for transient failures, with exponential backoff between attempts. Some failures have lower limits, and one that arrives partway through Claude's response may get no retry. By the time a runtime error is displayed, the retries that apply to it have already happened.

**Is a filtered response tried again?**
Once, under one condition. If the API's output content filter stops a streaming response before Claude has either finished thinking or started any text or tool call, Claude Code re-sends the request a single time within the retry budget. When the second response is stopped as well, the message is "Output blocked by content filtering policy".

**Does a retry ever change the request?**
Yes. A request whose input plus `max_tokens` exceeds the context limit would be rejected again if sent unchanged, so the retry uses a smaller `max_tokens`. Claude Code gives up retrying and compacts in two situations: when no reduction can fit, as when the conversation itself almost fills the context window, and when `max_tokens` can't be cut any further. Before v2.1.218, it could keep sending a reduced request that still didn't fit until the budget ran out, for example when the extended thinking budget exceeded the remaining context.

**What happens when a tool call is announced but missing?**
If a response says that Claude is calling a tool and contains no tool call, Claude Code asks Claude for it, up to two times. Before v2.1.307 it asked once. When both retries fail the same way, the turn ends with this line:

```
The model's tool call could not be parsed (retry also failed).
```

Send another message to try again.